**Our security policy is to revoke access the moment a key is rotated out. Can I do that with the previous EFS key on Google Cloud if I don't delete the key itself?**

Not yet, because leaving the key in place without its access isn't enough. After you replace, remove or turn off a key or bucket setting for Enterprise Frontier Safeguards (EFS, in beta) on Google Cloud, the old key or bucket has to keep working with the access that you granted. Anthropic still needs it for data that is already stored.

To learn the end date, retrieve the project's data controls through the beta data controls API on the Claude API. Once EFS stops using the key for new data, it appears in `retired_keys`, and you keep it working until the `expires_at` time listed there. Buckets follow the same rule under `retired_buckets`.